Yuki is writing an internal admin tool for a board game publisher. The tool already shows the change history of an agent's memories, which are kept in a memory store on Anthropic's beta API. Her editor now asks for a button beside each entry to strike it out, and Yuki needs to know which request the button should send.

The entries are memory versions, and the API adds one for every change to a memory. The operation that Yuki needs is Redact a Memory Version in the beta API:

```
POST /v1/memory_stores/{memory_store_id}/memory_versions/{memory_version_id}/redact
```

The path targets one version, so the button fills in both `{memory_store_id}` and `{memory_version_id}`. It is the same path that retrieves a version, with `/redact` added at the end. The method also changes: listing and retrieving versions use `GET`, while redacting uses `POST`.